In Grafana (self-hosted), the plugin that links Claude Code to a Grafana instance, four of the tool categories are Dashboards, Datasources, Prometheus and Loki. The Dashboards tools search, summarize and patch dashboards. The Datasources tools list and retrieve datasources. Query execution and metric exploration belong to the Prometheus tools, while the Loki tools handle log and metric analysis.